**New here, and curious: I keep hearing "Glasswing" mentioned alongside a Claude preview model. What's the connection, and can I try that model through Google Cloud?**

The model is Claude Mythos Preview, and Anthropic's Project Glasswing page at anthropic.com/glasswing is where to read more about it. Claude Mythos Preview is a research preview. Claude Models on Google Cloud (Google managed), the offering that Google operates as part of Agent Platform, provides it to invited customers, so trying it there depends on having an invitation.

Don't confuse it with the numbered Claude Mythos 5.2, 5.1 and 5 models. Those are listed with their own model IDs, such as `claude-mythos-5-2`, and are marked as limited availability.